**`rbacRoles.permissions.list` in the Anthropic TypeScript SDK**

`client.beta.organization.rbacRoles.permissions.list(rbacRoleID, { ...params })` lists the permissions of one RBAC (role-based access control) role in an organization. The method belongs to the SDK's beta namespace. It takes the role's ID as its first argument and a params object as its second, sends GET /v1/organizations/rbac_roles/{rbac_role_id}/permissions, and returns a `BetaRBACRolePermissionsPageCursor`.

```ts
// GET /v1/organizations/rbac_roles/{rbac_role_id}/permissions
await client.beta.organization.rbacRoles.permissions.list(rbacRoleID, { ...params });
```